Text equivalence in the Claude API's preserved-thinking prefix check covers three cases. Content given as a plain string matches a single text block holding the same text. Whitespace at the start or end of a text block is disregarded. Text blocks consisting only of whitespace are disregarded too. The prefix check exists to confirm that the conversation before a replayed `thinking` block is unchanged, and none of these differences counts as a change.